Migrating a legacy codebase takes an automated agent hundreds of steps, each adding file contents and test output to the conversation. To stay under the limit, the developer wrote a script that deletes the oldest half of the history whenever it grows large, and is now asking what the platform itself recommends.

On the Claude API, server-side compaction is the primary context management strategy for agentic workflows and long-running conversations. It fits this agent because standard requests preserve previous turns completely, and every message in `messages`, tool results included, counts toward the context window. A run of this length will eventually approach that limit, whether the model's window is 200k or 1M tokens.

The developer should turn to server-side compaction first rather than extend the deletion script, and read the `usage` field in each response to see how much each step consumes.